**Installing the Claude LTI as an app in Canvas**

The Claude LTI, which connects Canvas to Claude for Education, is installed as a Canvas app after its developer key exists:

1. Go to Admin -> Settings -> Apps.
2. Click "View App Configurations," then select "+ App."
3. Set **Configuration Type** to "By Client ID."
4. Enter the Client ID generated for the Claude LTI developer key.
5. Click "Install" and refresh the course page.